**Q: Calls to one of my agency client's stores fell off and I can't tell why. I believe Windsor.ai for Local Business has an agent for investigations like this. Is that so?**

It does. The Windsor.ai for Local Business plugin for Claude includes an agent called `local-business-analyst`, described as a local business analyst for Windsor.ai. It is meant for multi-step work, and diagnosing a drop in calls is one of its stated uses, along with drops in direction requests or views. The agent's scope can be one local business or every location of a brand or agency client, so it fits both your single store and a look across all of that client's locations.